**Q: I've got a list of versions for one memory. How do I tell which one is current? The memory is managed with `anthropic_beta_memory` in Anthropic's Terraform provider.**

Compare IDs. Memory versions don't have a flag that marks the latest one, so nothing on a version itself tells you whether it is current. The answer is on the memory instead.

The `anthropic_beta_memory` resource exposes a read-only attribute, `memory_version_id`, in the form `memver_...`. It is the ID of the memory version that holds the memory's current content. Go through your list of versions and find the one whose ID equals `memory_version_id`, and that version contains the text the memory has now.